# Briefing: what users see when TRES suggests a match

The `tres-invoice-bill-matching` skill in the TRES Finance plugin for Claude Code pairs blockchain transactions with invoices or bills in an ERP, the connected accounting system. It sets specific rules for how Claude displays candidates, and the layout depends on which side is being suggested.

**Invoices or bills suggested for a transaction.** The list is numbered, ordered best fit first and capped at 5 entries. The skill's stated reason for the cap is that "too many choices is worse than too few." Every row contains the confidence tier, the dollar amount, the customer or vendor name, the `invoiceNumber` or `billNumber`, the due date and the `primaryMatchFactors`, for example `amount_exact` or `contact_match`.

**Transactions suggested for an invoice or bill.** This list also stops at 5. Each entry shows the transaction hash truncated in the form `0xabcd…1234`, the sender → recipient addresses shortened the same way, the token amount with its symbol, the fiat value and the timestamp. Many transactions cluster near the same amount, so the addresses and token amounts help tell them apart when fiat value alone is ambiguous. If no candidate is a good match, Claude is told to say that and request a hash instead of dumping a long list of guesses.

**What stays hidden.** Internal IDs such as `subTxId`, the identifier of a sub-transaction within a ledger transaction, must never be shown, because they mean nothing to the user. Claude keeps the `subTxId` for the later mutation and refers to the transaction by its hash in all visible output.